**Q: Claude Code says my `.claude.json` is corrupted and printed some `cp` command. Am I supposed to run that? I'm on Windows.**

Yes, and on Windows you run it in PowerShell. On other systems, use your terminal. The line appears when Claude Code can't parse `~/.claude.json` and has found a backup. The output says where the corrupted file was saved, names the backup, and gives the command that copies it back:

```text
The corrupted file has been backed up to: /home/user/.claude/backups/.claude.json.corrupted.1793664000000
A backup file exists at: /home/user/.claude/backups/.claude.json.backup.1793660400000
You can manually restore it by running: cp -f "/home/user/.claude/backups/.claude.json.backup.1793660400000" "/home/user/.claude.json"
```

Use the line from your own output, since paths and timestamps will differ.